**We sometimes resume a stored conversation under a different account. Will the thinking blocks still work on the newer Claude models?**

Only if that account is linked to the one that produced them. Thinking blocks from Claude Haiku 5.5, Claude Fable 5.2, Claude Mythos 5.2, Claude Opus 5.6 and Claude Sonnet 5.6 work in the producing account or a linked one, and nowhere else.

For Claude Haiku 5.5, Claude Fable 5.2 and Claude Mythos 5.2, a block sent by another account is dropped and reported with reason `organization_binding_mismatch` on the Claude API and, where offered, Google Cloud Vertex AI. For Haiku 5.5 the request succeeds and the report appears with the beta header. The behavior of Opus 5.6 and Sonnet 5.6 has not yet been observed directly.